**Claude Code support and other help channels for Claude apps gateway**

Claude Code support takes questions and feedback about Claude apps gateway. It's one of three channels. The second is opening an issue on the Claude Code GitHub repository at `github.com/anthropics/claude-code/issues`, and the third is contacting the organization's Anthropic account team. Gateway stderr, audit logs and debug files should be reviewed and redacted before they're posted to a public issue.